Before changing workspace settings for a shipyard's welding-procedure assistant, an engineer wants to know which changes permanently start a record of Anthropic staff access. That record is Access Transparency. It turns on one workspace at a time and can't be turned off afterward.

The triggers depend on where Claude runs:

- **Claude Platform or Claude Models on Google Cloud (Anthropic managed):** turning on Enterprise Frontier Safeguards (EFS, in beta), attaching a customer-managed key, or turning off Anthropic Human Review for the workspace.
- **Claude Platform on AWS:** turning on EFS for the workspace or attaching a customer-managed key to it.

If the shipyard offered EFS to its own customers on any of these platforms, different Access Transparency rules would apply, but only in the organization that carries the customers' traffic.